`tools` → `system` → `messages` is the hierarchy behind cache invalidation in Claude prompt caching, the Claude API feature that reuses stored prompt prefixes. Each level builds on the ones before it, so a change invalidates its own level and every later one. Editing at the system level therefore discards the cached system prompt and the cached messages, while the tools cache stays valid. Modifying tool definitions, whether names, descriptions or parameters, hits the first level and invalidates the entire cache.